Every Office add-in depends on the Microsoft Office.js runtime script, and the Claude for M365 add-in gets it from `appsforoffice.microsoft.com`. Office and its add-ins also use the Microsoft Ajax JavaScript Library, which comes from a domain that Microsoft lists as required for Microsoft 365: `ajax.aspnetcdn.com`. An IT team allowlists both domains whether inference goes to the Anthropic API (1P) or to an LLM gateway, Amazon Bedrock, Vertex AI, or Microsoft Foundry (3P).